**Checking what happened to a fallback credit token**

After retrying a refused request with a `fallback_credit_token` in the beta Claude Messages API, a developer can see the result in the retry's response. Any non-batch request that included the token gets an outcome, whichever of the two retry forms was used to redeem it. Batch processing is the exception: a batch item may include the token without error, but the token has no effect and no outcome is returned. The outcome, when there is one, is found at `usage.fallback_credit`.